**For pulling the text out of a long documentation page, `get_page_text` is the browser action meant for that in Claude's beta Messages API, isn't it?**

It is. The `get_page_text` action of the `browser` toolset returns the page's visible text content as plain text and prioritizes article content. That makes it suited to articles, documentation and other text-heavy pages. Its input, `BetaBrowserGetPageTextInput`, takes an optional `tab_id` and falls back to the active tab when that is omitted. By comparison, `read_page` returns a structured accessibility tree with element references like [ref_7] that later actions can use as targets.